**What to add to `messages` to set a new effort level**

To move a Claude conversation to `low` effort partway through, a request needs one extra array element and no edit to its top-level `output_config.effort`. The element carries no text, so its `content` is an empty list. Here it precedes a new user turn:

```json
[
  {"role": "system", "content": [], "output_config": {"effort": "low"}},
  {"role": "user", "content": "Summarize the plan in one sentence."}
]
```

The first entry is an effort-only system message, the mechanism behind per-message effort. The feature is in beta on the Claude API and works on select models.